A chief technology officer at a regional logistics firm is asked by her board whether anyone has measured what an AI coding agent does for a real engineering organization. She wants outside research she can cite, with its sponsor disclosed.

One such study is the IDC Business Value Solution Brief for Claude Code. Anthropic sponsored it and shared the findings on December 3, 2026, in an article titled "Understanding the business value of Claude Code." IDC examined how four U.S. organizations use Claude Code, Anthropic's coding agent, across the software development life cycle (SDLC). The study estimated impact in three areas: developer time savings, software delivery speed, and code modernization. When she presents it, she can say that the research is IDC's, that Anthropic sponsored it, and that it covers four organizations. The full report is available through a form on the article's page, alongside a report snapshot.